**True or False: Checking What You Know About Fine-Grained Tool Streaming**

Fine-grained tool streaming lets a client receive a tool's input while Claude generates it. The server neither buffers the input nor validates it as JSON. Judge each statement about this Claude Platform feature, then read the answer.

**1. "The feature is eligible for HIPAA readiness."**
True. Its HIPAA status is Eligible.

**2. "Zero data retention eligibility comes with no conditions."**
False. The feature is eligible for zero data retention (ZDR), but restrictions apply to Covered Models. A summary that says only "ZDR eligible" drops part of the status.

**3. "The ZDR and HIPAA statuses are tied to a named endpoint."**
True. The applicable endpoint for both is `/v1/messages`.

**4. "Support in the Messages API covers a short list of models."**
False. The Messages API carries the feature with the status Available, and the model coverage is all models.

**5. "On AWS, only Amazon Bedrock works."**
False. Amazon Bedrock, Amazon Bedrock (bedrock-runtime) and Claude Platform on AWS all support it with the Messages API, for all models.

**6. "Enabling streaming on a request is enough to get it."**
False. A user-defined tool also needs `eager_input_streaming` set to `true`. Omitting the field gives standard buffered streaming, unless the request sends the `fine-grained-tool-streaming-2025-05-14` beta header, which the field replaces.

**7. "The accumulated tool input always parses."**
False. The fragments can form partial or invalid JSON, and a response that stops with `max_tokens` can end in the middle of a parameter. Guard the parse before running the tool.